**If I put an IAM role on my agent in Bedrock, every session of that agent is locked to that role, correct?**

That isn't how it works. In Managed Agents on Amazon Bedrock (beta), the agent's `execution_identity` is the IAM role that a session of the agent can take when its create-session request names no role. It does not restrict the roles of the agent's sessions, because a create-session request is free to name a different role.

The value is an object:

```json
{"type": "aws_role", "role_arn": "<role ARN>"}
```

Create Agent requires the field, and Amazon Bedrock answers a request with no role, or with an empty one, with a 400 error. Only a caller signed in as an IAM role can send a role, so only such a caller can create an agent.